Every Claude call from a hotel chain's front-desk app goes through Amazon Bedrock. Staff ask about late checkout and pet rules, and the developer currently appends the names of all retrieved policy pages under each answer, whether or not they were used.

Search results replace that list with citations attached to the text that draws on each page. The developer sends each page as a `search_result` block with a `source`, a `title`, a `content` array of text blocks, and `"citations": { "enabled": true }`, either in a user message or in a tool result.

On Amazon Bedrock the feature is available for all models through the Messages API. The same holds for Amazon Bedrock (bedrock-runtime), Claude Models on Google Cloud (Google managed) and Microsoft Foundry. The Messages API is the only API listed for search results on these four platforms, so the app should be built on it.